`--agent-proxy-url` tells the Claude Code self-hosted runner orchestrator the address of a self-hosted Agent Proxy, in the form `https://<proxy-host>:8443`. The orchestrator starts on-demand runners in self-hosted environments (public beta on Team and Enterprise plans) through your `spawn-runner` hook. That hook receives the address as `SELF_HOSTED_RUNNER_AGENT_PROXY_URL` and must set it on each runner it starts. On a new setup, put the runner egress rule in place before the first runner starts.

```bash
claude self-hosted-runner orchestrator \
  --environment-secret-file /etc/claude/environment-secret \
  --hooks-dir /etc/claude/hooks \
  --agent-proxy-url https://<proxy-host>:8443
```